**Q: After Claude turns my screen recording into a skill, where's the video stored? I'd like to rewatch it, then get rid of it.**

There's no video to rewatch. When you record a skill in Cowork in Claude for Mac (Pro, Max, Ultra, and Team plans), Claude reviews the recording to build the skill, and the video and audio aren't retained.

What remains is a set of screenshots from the session. To see them, open the Cowork task and expand the Recorded demonstration step. Those screenshots live in that task, so deleting the task removes them. During the session itself, everything on your screen and everything you say is captured, so keep passwords and sensitive information out of it.